An online bookstore's catalog-cleanup agents run on self-hosted Claude Managed Agents. The developer hopes to swap back to release 0.16.x quietly at midday, while the admin tool keeps sending requests.

Redeploying an old release needs a planned outage. The developer stops the clients first and lets running sessions finish if they can. After that, any workers that the team started itself get stopped.

The target version adds one more task. When the old release is 0.16.x or earlier, sessions can lose their `/workspace` files as it starts, so the developer copies the needed files beforehand. Recovering them afterward is possible only on Docker Compose. A bookstore running on Kubernetes has no such recovery, which makes the copy taken before the redeploy the one to rely on.